Switching between Azure hosting and Anthropic hosting on Microsoft Foundry does not change which API offers thinking between tool calls. Managed Agents is unlisted for the feature on Microsoft Foundry (hosted on Azure), and it is equally unlisted on Microsoft Foundry (hosted on Anthropic). On either one, the API that lists interleaved thinking is the Messages API.